**`phone:update:voicemail` and `phone:delete:voicemail`**

`phone:update:voicemail` and `phone:delete:voicemail` are granular OAuth scopes for Zoom Phone. According to the granular scopes reference in the Zoom plugin (a partner-built Claude plugin in Anthropic's knowledge-work-plugins repository), the first belongs to the endpoint "Update Voicemail Read Status" and the second to "Delete a voicemail". Both are listed in three forms: unsuffixed, with `:admin`, and with `:master`.

```
phone:update:voicemail
phone:update:voicemail:admin
phone:update:voicemail:master
phone:delete:voicemail
phone:delete:voicemail:admin
phone:delete:voicemail:master
```